Omar, a platform engineer at a Claude Enterprise organization eligible for Project tags, notices his Claude Code usage is reported under a claude.ai Project although he never configured one. He wants to know why, and where he could name a Project himself.

The relevant key, `attributionProject`, is unset by default. In that state usage lands under a Project only if some other source names one, for example the organization's default from `attributionProjectPolicy`.

To set it, he can use any of the four settings files: user (`~/.claude/settings.json`), project (`.claude/settings.json`), local (`.claude/settings.local.json`) or managed. The value is a string holding a Project UUID, a Project ID, or a billing group on a Claude apps gateway. The key requires Claude Code v2.1.305 or later, and a repository's own files count only when its folder is trusted.